**Parser crashed on a Claude Enterprise usage row with `model` set to `null`. Bad data?**

It's valid data. Claude Enterprise cost and usage reports can now contain `null` in three fields: `model`, `product` and `context_window`. This applies to data from November 1, 2026 (UTC), and it affects both the Usage and Cost Analytics API and the Claude Enterprise Analytics API. The fix belongs in your integration, which needs to accept `null` for these fields. Since your crash was on `model`, check the handling of `product` and `context_window` at the same time, because a schema that demands a value there can fail the same way.